FedRAMP stands for the Federal Risk and Authorization Management Program. It provides a standardized approach to security assessment for federal cloud services. Anthropic described the program in those terms on April 2, 2025, when it announced that federal agencies could use Claude on Google Cloud's Vertex AI in environments authorized up to FedRAMP High.